**Measuring a connector's daily activity across Claude products**

How much one connector was used on a given day can be read per product in the beta organization Analytics API of the Claude API. Cowork activity metrics come in `BetaAnalyticsConnectorCoworkMetrics`, Claude Code activity metrics in `BetaAnalyticsConnectorClaudeCodeMetrics`, and Claude.ai activity metrics in `BetaAnalyticsConnectorChatMetrics`. The object for per-connector activity data on a given day is `BetaAnalyticsConnectorActivity`.

```
BetaAnalyticsConnectorActivity object
```